**Q: Our chat app lowers effort halfway through a conversation for easy follow-ups. Messages and system prompt stay untouched, yet cache reads dropped. How could effort affect caching?**

On the Claude Messages API, the top-level effort setting (the one applied to the request as a whole) shapes the rendered prompt. Leaving your own text alone therefore doesn't guarantee that the rendered prompt stays the same. When top-level effort changes in the middle of a conversation, all or part of the prompt cache can be invalidated, which fits the drop you observed.

Compare `cache_read_input_tokens` on turns just after a switch with turns that keep the same effort. If you need to vary effort within a conversation, the per-message form of effort keeps the cache, on the models and `thinking` settings that accept it.